**What does Claude Opus 4.8 cost, and is batching any cheaper?**

The base price for Claude Opus 4.8 is $5 per million input tokens and $25 per million output tokens. You will see "million tokens" abbreviated as MTok, so the price is also written $5 / $25 per MTok.

Requests sent through the Batch API get a 50% discount, and it covers input and output alike. That works out to $2.50 per MTok in and $12.50 per MTok out.

As an example, a workload of 10 million input tokens and 2 million output tokens costs $50 + $50 = $100 at the base price. The same token counts submitted through the Batch API cost $50.